**Briefing: the `contact-center/web` skill in the Zoom plugin**

*Location and scope.* The skill belongs to the partner-built Zoom plugin in Anthropic's knowledge-work-plugins GitHub repository. Its subject is the Zoom Contact Center SDK for Web.

*Frontmatter.* The metadata at the top of the skill's `SKILL.md` file reads:

```yaml
name: contact-center/web
description: "Zoom Contact Center SDK for Web. Use for web chat/video/campaign embeds, engagement event handling, app-context integrations, and Smart Embed postMessage workflows."
user-invocable: false
triggers:
  - "contact center web"
  - "zcc web sdk"
  - "getengagementcontext web"
  - "onengagementcontextchange"
  - "contact center smart embed"
  - "zcc-init-config-request"
```

The description names four uses: embeds for web chat, video and campaigns; handling of engagement events; app-context integrations; and Smart Embed postMessage workflows. The skill is marked `user-invocable: false`, and it lists six trigger phrases.

*Smart Embed.* One trigger, "contact center smart embed", names an integration mode that the skill covers directly. According to the skill, Smart Embed works through an iframe combined with a `postMessage` event contract.

*Handoffs.* Under its Chaining heading, the skill points to three other skills in the plugin:

- `zoom-apps-sdk`, for in-client app APIs and auth flows
- `oauth`, for identity and OAuth
- `cobrowse-sdk`, for the cobrowse workflow

*Operations.* The skill's `RUNBOOK.md` is a preflight and debugging checklist described as taking 5 minutes.